Growers ask a crop-advice assistant questions all season long, and its developer currently drops the oldest messages, which loses early details about soil and planting dates. The product runs on Microsoft Foundry (hosted on Azure).

On-demand compaction offers an alternative to dropping them. The application asks Claude for a summary at a time it chooses, and the returned `compaction` block replaces the summarized messages at the start of `messages`. On Microsoft Foundry (hosted on Azure) the feature is in beta through the Messages API on seven models:

- Opus: Claude Opus 5.5, Claude Opus 5, Claude Opus 4.8
- Sonnet: Claude Sonnet 5.6, Claude Sonnet 5.5, Claude Sonnet 5
- Haiku: Claude Haiku 5.5

After picking one of these, the developer sends the conversation with `"compaction": {"type": "summarize"}` and the `compact-2026-09-04` beta header, keeping the same system prompt and tools as the rest of the conversation.